A QA engineer's test agent clicks "Delete draft", a native pop-up asks "Are you sure?", and his driver closes it silently. The model carries on without knowing a pop-up appeared.

With the browser toolset (`browser_toolset_20260801`, a beta helper in the Anthropic TypeScript SDK), none of the member tools answers a dialog. The driver, his subclass of `BetaAbstractBrowserToolset20260801`, reports it through `browserState(ctx)`, the required constructor option that describes the browser after each call. That function must return every open tab and drain the driver's pending state changes. Those changes include opened tabs and downloads, typed as the generated `BetaBrowserStateChange` types, and one `{ type: 'dialog_dismissed', kind, message }` entry for each native dialog the driver dismisses.

He queues an entry whenever he dismisses a pop-up and empties the queue in the report:

```ts
browserState: () => ({ tabs: tabs(), state_changes: backend.drainChanges() })
```